**Q: I already have rough cell type labels for my spatial data. How do I get resolVI to use them when it trains?**

Name the label column during setup and turn on semi-supervised mode. resolVI is the scvi-tools method that learns cell type assignments and spatially-aware representations from spatial data. In the scvi-tools skill of Anthropic's bio-research plugin, the initial predictions are stored in `adata.obs["predicted_celltype"]`, and training looks like this:

```python
scvi.external.RESOLVI.setup_anndata(
    adata,
    labels_key="predicted_celltype",
    layer="counts"
)

model = scvi.external.RESOLVI(adata, semisupervised=True)

model.train(max_epochs=50)
```

`labels_key="predicted_celltype"` identifies the initial cell type predictions, and `semisupervised=True` makes the model use those labels. The example trains with `max_epochs=50`. The class comes from `scvi.external`, not `scvi.model`.